Gareth, a retired bus driver, wants to try asking Claude about his household finances for a month or so. Before he begins, he has two practical questions: how does the link to his PocketSmith account get made, and can he undo it if he loses interest?

The Claude marketplace listing for PocketSmith Complete Access, the connector that gives Claude access to PocketSmith data, covers both points. Claude connects to PocketSmith via OAuth, an authorization method. In practice, this means Gareth signs in with PocketSmith at the moment he connects.

The second answer is that he can revoke access at any time. If Gareth decides after his trial month that he is finished, he can withdraw the access then, or sooner if he prefers.